**Fallback entry `speed`: not set versus `"standard"` (Claude API server-side fallback)**

In server-side fallback, each fallback entry names a model that can take over a refused request, and the entry may include `speed`. On a fast mode request, an entry with no `speed` runs fast where fast mode is available and has room, and at standard speed otherwise. An entry with `speed: "standard"` does not depend on availability: its attempt always runs at standard speed.